Research data management in Anthropic's Bio-Research plugin is served by an included Synapse MCP server, and Zenodo, Dryad and Figshare are named as alternatives outside the included set. The four belong to one connector category, Data repository, which the plugin's files in anthropics/knowledge-work-plugins represent with the placeholder `~~data repository` for the user's connected tool.